At a game studio, Tomasz built a script that stops his build-pipeline agent at tricky moments, copies the transcript into a request to a stronger model, and pastes the reply back as a new message. He wants to know what would replace those steps if he moved to something built in.

The advisor in Claude Managed Agents (beta header `managed-agents-2026-04-01`) covers each of them. An advisor is a more capable model named in the agent's `multiagent` roster as `{"type": "advisor", "model": ...}`. When the working model calls its `advisor` tool, the platform puts the conversation so far in front of the advisor model. The guidance comes back to the working model at the point of the call, and sampling continues within the same turn. Tomasz copies no transcript and restarts nothing. From outside, the primary thread pauses, an advisor thread appears and disappears, and the primary thread resumes with the guidance folded in.